**`client.skills().versions()` in the Anthropic Rust SDK**

`client.skills().versions()` manages the versions of a skill in the Anthropic Rust SDK. Its `create` and `retrieve` methods return `SkillVersion`, its `list` method returns `Page<SkillVersion>`, and its `delete` method returns `DeletedSkillVersion`. Every path includes the `skill_id`, and the two methods aimed at an existing version add a `version` segment.

| Method | Endpoint |
| --- | --- |
| `create(VersionCreateParams)` | `POST /v1/skills/{skill_id}/versions` |
| `retrieve(VersionRetrieveParams)` | `GET /v1/skills/{skill_id}/versions/{version}` |
| `list(VersionListParams)` | `GET /v1/skills/{skill_id}/versions` |
| `delete(VersionDeleteParams)` | `DELETE /v1/skills/{skill_id}/versions/{version}` |